**Thinking and redacted thinking blocks: streaming out, going back in**

Thinking and redacted thinking blocks, the two Claude API response blocks associated with Claude's reasoning before an answer, move in both directions. They can be streamed to the application, and the application can send them back to the API. During streaming, `output_tokens_details`, which holds the `thinking_tokens` count, arrives only in the final `message_delta` event. On the return trip, a thinking block that stays in the context is billed as input tokens, and one that the API strips or drops isn't billed.